`effort` has two homes in Managed Agents on Claude Platform. It can be set on the agent's model object, or it can be set in a session's model override. In both places it controls how many tokens Claude spends when responding. If neither carries a value, a default level takes over, and for some models that default is not the one the Messages API uses. An unset value therefore should not be assumed to behave the same in the two products.